To bridge a pause of 5 to 60 minutes in Claude prompt caching, the standard choice is a 1-hour entry written at 2× base input price. Claude Fable 5.2, Claude Fable 5.1 and their Mythos counterparts change the arithmetic: at 0.025×, reading costs almost nothing, and missing hurts far more by comparison. Unless pauses regularly run close to an hour, it usually costs less on these models to stay on the default 5-minute lifetime and refresh the entry while idle. This technique is called a keep-alive.